# Five mistaken assumptions about Linked billing apps

Linked billing lets an app bill Claude API requests to customers who link their organizations to it. It's part of Claude Platform OAuth, a beta whose behavior can change. Each assumption below is wrong.

**"Fixing what was rejected resubmits the app."** Once the status is **Not approved**, edits don't start a review, and you can't publish again on your own. Contact Anthropic support to request another review.

**"A rejected change is rolled back."** On a live app, the rejected change remains applied, and only your test users can make new connections.

**"I can delete the app and restore it."** Deletion is permanent and unlinks all customers. The control is **Delete app** under **Danger zone** on the **Settings** tab of the Claude Console, which you use after saving or discarding unsaved changes and confirm with a second **Delete app**. The row menu on the OAuth apps page has **Delete** too. Offering Linked billing afterward takes a new app, which starts in testing under a different client ID. Every customer links it from scratch, without their old spend caps.

**"Going live lifts the testing caps."** A spend cap limits what you can bill a customer monthly. One that a customer saved during testing persists after the app goes live. From then on, the customer is able to raise or remove it.

**"The DNS record waits until I get to it."** The TXT record that proves your domain is valid for 30 days from its first display. When **Check** says that it has expired, click **Get a new record** and add the replacement to your DNS.